**$120 spent, starting configuration unchanged**

Roughly 19 evaluation runs and $120 USD ended with the same configuration they began with: cached Claude Sonnet 5 at default effort, passing 79.5% of held-out tau2-bench retail tasks for $0.062 USD each. The cost-cutting candidates (`low` effort, a pair of prompt edits, and the combination) all came in at 77.2%, below the 78.9% minimum. Their savings of 10% to 14% also missed the required 15%. Keeping nothing is a possible outcome of the Claude API skill's `hillclimb` command, as this second search of September 2026 showed.